**Two developers ran Claude Code on their laptops yesterday, but the Compliance API shows only one of them. What should I check?**

Look at how each one authenticated. Claude Code on a user's machine, whether in the terminal, Claude Desktop, or an IDE extension, appears in the local session endpoints (`/v1/compliance/apps/sessions/local`) with `product_surface` `claude_code`, and that coverage is stable. Capture applies while the user is signed in with their Claude Enterprise account.

The missing developer's session isn't returned if it was authenticated with a Claude Console Developer API key. It is also left out if it ran through a third-party cloud platform such as Amazon Bedrock, Claude Models on Google Cloud (Google managed), or Microsoft Foundry. Running on a laptop doesn't override either exclusion.